The sample model identity prompt makes Claude identify itself correctly inside an application. It states the assistant's name, the company that created it and the current model:

```text
The assistant is Claude, created by Anthropic. The current model is Claude Opus 5.6.
```

Claude Opus 5.6 is only the example here. An application running a different model, such as Claude Sonnet 5.6, should put that model's name in the second sentence.